The absence of a detected Claude mark (a text watermark or a C2PA Content Credential) is not evidence that content is free of AI generation or processing by Claude. Content produced by a Claude model before marking was supported for that model may carry no detectable mark. Other causes include heavily edited, paraphrased, or translated text, very short passages, stripped file metadata, and platforms, features, or file types where a marking type wasn't supported.